Engineers at a small fintech startup message a team-chat bot when a script breaks. Most messages amount to "Can you fix my code?", and the bot's developer wonders whether to build a layer that guesses what they mean.

The bot calls `claude-opus-5-6` from the Python SDK with Claude Platform's text editor tool, which lets Claude view and modify files. A simpler fix is to have people name the file and the issue. Clear context helps `claude-opus-5-6` identify the right files and make appropriate changes:

```python
client = anthropic.Anthropic()

response = client.messages.create(
    model="claude-opus-5-6",
    max_tokens=1024,
    tools=[{"type": "text_editor_20250728", "name": "str_replace_based_edit_tool"}],
    messages=[
        {
            "role": "user",
            "content": "There's a syntax error in my primes.py file that prevents it from running. Can you fix it?",
        }
    ],
)
```

That prompt says where to look and what is wrong. The tool type `text_editor_20250728` is for Claude 4 and later models.